A senior counsel at a hardware maker always organizes his launch memos under the same headings, and his general counsel expects that layout. He wants drafts from Claude to follow it instead of a generic outline.

The place to say so is Part 2 of the cold-start-interview skill, the setup interview of the product-legal plugin in Anthropic's claude-for-legal repository. Its framework questions ask whether there are categories that every launch is checked against, such as contractual, privacy, IP and regulatory. They also ask whether review is a formal sign-off or advisory, and whether the output is a memo, a ticket comment or a Slack thread.

The answers feed the plugin's `/launch-review` skill, where the categories he names become the section headings of every launch memo. If he lists contractual, IP and regulatory, those are the headings his memos will carry.